**Q: A colleague told me the PKCE used with Zoom OAuth follows a published RFC, number 7636. Is that the right one?**

Your colleague has it right. PKCE, short for Proof Key for Code Exchange and pronounced "pixy", follows RFC 7636, which you can read at https://datatracker.ietf.org/doc/html/rfc7636. The Zoom plugin's OAuth skill names that RFC as the PKCE specification. It describes PKCE as a security extension to OAuth 2.0 for public clients, such as mobile apps, single-page apps and desktop apps, that cannot securely store a client secret. The skill lists PKCE as required for those clients and optional for confidential clients such as backend servers.